Autocomplete offers both `TextBlock` and `BetaTextBlock` to a Go developer wiring a lesson-availability tool into a music school's scheduling assistant, and the names give little hint about which to pick. For the tool runner in the Anthropic Go SDK, a beta feature that handles Claude's tool use loop automatically, the answer is the Beta-namespace type on both the input and the output side.

Input is a `[]anthropic.BetaMessageParam`:

```go
messages := []anthropic.BetaMessageParam{
    anthropic.NewBetaUserMessage(anthropic.NewBetaTextBlock("Is there a cello slot on Tuesday?")),
}
```

Output arrives as the `*BetaMessage` returned by `runner.RunToCompletion`, called `message` below. Its text blocks must be matched as `anthropic.BetaTextBlock`, not `TextBlock`:

```go
for _, block := range message.Content {
    switch block := block.AsAny().(type) {
    case anthropic.BetaTextBlock:
        fmt.Println(block.Text)
    }
}
```

The same prefix appears on the surrounding types, such as `anthropic.BetaTool` and `anthropic.BetaToolRunnerParams`.